Can one session run with another system prompt than its agent was given? In Claude Managed Agents, under `managed-agents-2026-04-01`, it can. The model, system prompt and tools are normally defined when the agent is created, as the top-level `model`, `system` and `tools` fields of `POST /v1/agents`. To replace them for a single session and no other, the session request uses a form of its `agent` field named `agent_with_overrides`. The agent must exist before that session is created.